**Q: I'm curious what Claude Code is looking up online while it works on my project. Can a hook show me the search terms, and whether the search is limited to certain sites?**

Yes. Match a `PreToolUse` hook, which fires before the tool call runs, on `WebSearch`, the tool that searches the web. The search terms arrive as the string `query` in `tool_input`. Site restrictions arrive as two optional arrays: `allowed_domains` includes results only from the listed domains, and `blocked_domains` excludes results from the listed domains. Either array may be missing, so check before reading it.

For example, a search limited to one site has this `tool_input`:

```json
{
  "query": "react hooks best practices",
  "allowed_domains": ["docs.example.com"]
}
```